**Effort level in Claude Enterprise: does it affect cost, and can admins restrict it?**

It does, and they can. Higher effort uses more tokens than lower effort, and Claude Enterprise on usage-based billing charges according to how members use Claude.

Admins have two levers. The first is the effort level that new conversations start at. The second is a cap on the highest effort level that members can select. The starting level decides where a conversation begins, and the cap sets the ceiling that a member can't go above. Effort level is one of the model settings, so it changes how quickly members approach their spend limits. It doesn't set the point at which usage pauses, which is the job of the spend limits themselves.